A solo developer has built a browser-based screenplay editor and wants to send writers to Claude's approval page. He is stuck on a basic question: how does `auth.claude.com` know which product is asking, and where may it send people afterward?

The answer in Claude Platform OAuth, a Beta Service, is an OAuth app. It is a registration held in the developer's Claude organization (his organization account with Anthropic) that identifies his product to `auth.claude.com`. An OAuth app has a client ID, a name, a logo, a homepage, and redirect URIs.

Two of these show up directly in his code. The client ID goes in the body as `client_id` on every `POST` to the pushed authorization request, token, and revocation endpoints, even alongside a client assertion, the signed JWT that authenticates the app. An unknown client ID yields `invalid_client`. The redirect URI is where redirect errors such as `access_denied` arrive.